**Does the SDK validate computer tool inputs before they hit my driver?**

Don't count on it. With the beta computer toolset in Anthropic's Python and TypeScript SDKs, your driver (the class you write to operate the desktop) should check each field it uses. When a call can't be run, raise `ToolError` in Python or throw it in TypeScript. Claude sees the message and has the chance to send a corrected call, so say exactly what was wrong:

```python
from anthropic.tools import ToolError

def check_point(coordinate: list[int]) -> None:
    x, y = coordinate
    if not (0 <= x < 1280 and 0 <= y < 720):
        raise ToolError(f"[{x}, {y}] is outside the 1280x720 screenshot")
```

In TypeScript, `ToolError` is imported from `@anthropic-ai/sdk/helpers/beta/toolsets`.